**Merging reference and query cells while keeping their origin**

When reference cells and new query cells go into one AnnData object, each cell needs batch information saying where it came from. Setting `obs["dataset"]` to "reference" or "query" before concatenation provides it, and the merged matrix is then copied to `layers["counts"]`:

```python
import scanpy as sc

adata_ref.obs["dataset"] = "reference"
adata_query.obs["dataset"] = "query"
adata_combined = sc.concat([adata_ref, adata_query])
adata_combined.layers["counts"] = adata_combined.X.copy()
```

In Anthropic's bio-research plugin, the scvi-tools skill gives this code as the data preparation step of model surgery with scArches (single-cell architecture surgery).